**The `/usage` plan breakdown in Claude Code**

`/usage`, run at the Claude Code prompt on a Pro, Max, Ultra, Team, or Enterprise plan, includes a breakdown of what counts against your plan limits. It has three parts: Attribution, Recommendations, and Loops (the last needs v2.1.242 or later). Pressing `d` or `w` switches the view between the last 24 hours and the last 7 days. Treat the numbers as approximate. Claude Code computes them from local session history on the machine where you run the command, so activity on other devices or on claude.ai is left out.